Under a minute is how long an agent needs to get started in the Ambiguous workspace, by the account of the Ambiguous plugin listing in the Claude marketplace. That figure is given for getting started through a command-line interface (CLI) or through the Model Context Protocol (MCP). Ambiguous is presented on that page as a workspace where work flows between a team and its agents.